A developer named Olu has drafted several back-and-forth conversations between frustrated gym members and front-desk staff. He wants his agent in the freeform breakout of Anthropic's Agent SDK workshop to work with these exchanges as open cases, each tied to a member.

These belong in `tickets.json`, one of the two files used by the `support` tool category; the other is `customers.json`. The file goes in `02-breakouts/freeform/data` and has this shape:

```json
[{"id": "T-...", "customer_id": "C-...", "subject": "...", "status": "open", "priority": "...", "thread": [{"from": "...", "at": "...", "body": "..."}]}]
```

Ticket IDs carry the prefix `T-`, and `customer_id` holds a value with the customer prefix `C-`. The conversation itself is the `thread` array, in which each message has `from`, `at` and `body` fields. Olu makes one ticket per conversation and one `thread` entry per message.